Projects that already store their instructions in an AGENTS.md file can be used in Claude Code without changes, provided they contain no CLAUDE.md. The missing CLAUDE.md is the condition: in that case Claude Code loads AGENTS.md instead. The fallback needs version 2.1.277 or newer, while certain setups, Amazon Bedrock and telemetry-off installations among them, need 2.1.281 or newer.